A procurement lead negotiated custom rates for Claude Haiku 5.5, and Tomasz, the platform engineer, entered them into the company's Claude apps gateway. Now he wonders whether very long prompts will still jump to a pricier tier and drain developers' spend caps faster.

The answer depends on his `pricing.overrides` rows, the gateway setting (v2.1.227 or later) that supplies rates for a given upstream, meaning the provider that serves the request. At list price, Claude Haiku 5.5 has a higher rate for prompts over a token threshold, which gateway servers running Claude Code v2.1.293 or later apply to the whole request. When one of Tomasz's override rows matches a request, that row's rates are used regardless of prompt length, so the list-price long-prompt rate doesn't apply. The exception is a row that sets `long_prompt`. To keep one flat rate for short and long prompts, he leaves `long_prompt` unset.